Marisol runs operations at a twelve-person architecture studio that pays for a Claude Team plan. She wants a copy of everything the studio has discussed with Claude, but she can't find any option for pulling the whole company's records, and a colleague on a personal Pro subscription says his export screen looks different.

The feature Marisol needs is the organization data export, and it is available only to the Primary Owner of a Team or Enterprise plan. If she doesn't hold that role, the studio's Primary Owner has to run the export. Her colleague's case is different: individual users on a Free, Pro, Max, or Ultra plan use the separate personal Claude data export, which is not the organization export.